An hour ago, Sam stopped the process that let him follow a migration script from his phone. He wants back just the main conversation it began with, and none of the extra sessions he opened later.

Sam was running `claude remote-control`, the Claude Code Remote Control server that links local sessions to claude.ai/code and the Claude app. In the same directory, he runs:

```bash
claude remote-control --continue
```

The `--continue` flag restores only the session the server started with, and the process exits once that session ends. It is usable for about four hours after the server stops, so Sam is within the limit. Should the directory have no record of its own, Claude Code takes the newest record from the other git worktrees of the same repository.